Responsibility for Tasks, the foundation for durable asynchronous execution in the Model Context Protocol (MCP), changed hands on 2026-10-16. On that date the Tasks scope left the Agents WG, and its leads moved along with it. The receiving working group had been known as the Triggers and Events WG, and in that same update it was renamed the Tasks and Events WG.